A claims director fears that an AI tool will confidently guess at an ambiguous policy clause and leave her unable to defend the outcome. Bill Pieroni, DXC Technology's Global AI, Strategy & Growth Executive, addressed this concern in Anthropic's case study on DXC, which does not name a model version. "Claude reasons in language a client can read, defend, and audit," he said. On ambiguity, his view was that "Claude does a better job at flagging uncertainty and asks when there's uncertainty rather than guessing," and he added, "That type of behavior is what regulated work like insurance demands." He also spoke about the vendor: "Anthropic is truly unique in that it engineers safety into the model versus bolting it on as some kind of afterthought." These are Pieroni's judgments following DXC's evaluation of models.